**Getting current or specialized information into Claude's answers**

Some questions depend on recent events or on specialized knowledge that is best found online. A server might ask Claude about the newest quantum computing developments, for instance, and want an answer drawn from what is on the web now. For developers using Claude through Google Cloud's Vertex AI, the feature that meets this need is the built-in web search tool, named `web_search`. With it enabled, Claude can query the internet and use what it finds to respond to the user.